To test proposed translation answers in a gap inventory, Anthropic's Claude Code Migration Kit sends each batch, grouped by file or struct, to two agents kept in separate contexts and run at the same time. Neither can see what the other decided, and a verdict needs a cited line of justification. Their model is the `[reviewer model]` named in the Model plan, and falling back on the session default must be logged as a deviation. The kit's prompt calls these agents skeptic reviewers.